**Reacting to breakout rooms starting in a Windows app**

A C++ app on Windows that must act when Zoom breakout rooms begin writes a class derived from `IMeetingBreakoutRoomsEvent` and overrides `OnBreakoutRoomsStartedNotification`. The header to include is `meeting_breakout_rooms_interface.h`. In the Zoom plugin's reference for the Windows Meeting SDK, an instance of that class is registered through `SetEvent()` on the object returned by `pMeetingService->GetBreakoutRoomsController(nullptr)`, an `IMeetingBreakoutRoomsController`.

```cpp
class MyBreakoutRoomsEvent : public IMeetingBreakoutRoomsEvent {
public:
    void OnBreakoutRoomsStartedNotification(const wchar_t* stBID) override {
        // Handle breakout rooms started
        wprintf(L"Breakout rooms started: %s\n", stBID);
    }
};
```